The context window and max output are the same for all four of the latest Claude models. Claude Fable 5.2, Claude Opus 5.6, Claude Sonnet 5.6 and Claude Haiku 5.5 each have a context window of 1M tokens and a max output of 128K tokens. The 128K figure is the limit for the synchronous Messages API.